Other gateways, meaning an LLM gateway or API gateway that an organization already runs, can be used with Claude Code in place of Claude apps gateway, Anthropic's own self-hosted option. Two cautions apply. Anthropic does not endorse, maintain or audit other gateway products. Anthropic also does not support routing Claude Code to non-Claude models, whichever gateway is in use.